**Will Claude count items exactly from a small thumbnail?**

*We want to send warehouse thumbnails, about 150 pixels wide and sometimes sideways, to the Claude API and treat the screw counts as inventory numbers. Vision models count exactly, right?*

No, and your setup runs into several known limitations. Claude's object counts are approximate and might not be precisely accurate, especially when an image holds large numbers of small objects, as a bin of screws does. Separately, Claude might hallucinate or make mistakes on images that are low-quality, rotated, or very small, meaning under 200 pixels. Your thumbnails are below that size and some are rotated. Send larger, clear, correctly oriented photos, and treat any count that comes back as an estimate to be checked.